Housekeeping for Claude Managed Agents (beta) sessions comes down to four operations in Python: see what exists, inspect one, archive one, or delete one. Seeing what exists needs no arguments. The other three need the session's ID, a string like `"sesn_011CZxAbc123Def456"`, passed as `session_id`. The methods are `list`, `retrieve`, `archive` and `delete`, all found under `client.beta.sessions`.

```python
sessions = client.beta.sessions.list()

session_id = "sesn_011CZxAbc123Def456"
session = client.beta.sessions.retrieve(session_id=session_id)
client.beta.sessions.archive(session_id=session_id)
# or, to delete it:
# client.beta.sessions.delete(session_id=session_id)
```